The `anthropic_beta_plugin_marketplace` data source in the Anthropic Terraform provider exposes nine read-only attributes: `created_at`, `default_installation_preference`, `id`, `last_sync_ended_at`, `last_sync_read_sha`, `name`, `owner`, `source` and `sync_status`. The `created_at` string is in RFC 3339 format, and `id` is the marketplace's ID, prefixed `marketplace_`. The `name` stays fixed for the plugin marketplace's lifetime.

```hcl
data "anthropic_beta_plugin_marketplace" "example" {
  marketplace_id = "marketplace_..."
}

output "marketplace_name" {
  value = data.anthropic_beta_plugin_marketplace.example.name
}
```